**Order of operations question: does Claude Code check permission rules or the auto mode classifier first?**

Permission rules come first. The classifier, which in auto mode blocks tool calls it judges irreversible, destructive, or aimed outside your environment, is a second gate that runs after the permissions system.

That ordering matters when you're deciding where to enforce an organization's policy. Entries in the `autoMode` settings block shape the classifier's decisions, so they operate at the second gate. To stop Claude's matching calls before the classifier runs at all, use `permissions.deny` in managed settings. A deny rule can't be overridden by the classifier or by user intent.